**Do I have to create fresh user profiles to start using Linked billing?**

We already have user profiles for our customers in our Claude organization, with months of usage on them. I'm worried linking will reset that or give them new IDs.

**Answer:** You can link the ones you have. A user profile is a record that lives in your own Claude organization and stands for one of your customers. Linked billing, in beta on the Claude API, accepts an existing profile with one exception: an archived profile can't be linked. Linking leaves the profile's ID as it was and doesn't alter its usage history, so the IDs you've stored with your customer records stay valid.